A game studio's agent collects playtest notes from an issue tracker through an MCP server. One tester's connection breaks, and the developer wants the raw evidence: which step failed, what the server said, and whether renewal was even possible.

Claude Managed Agents (beta) returns this from `mcp_oauth_validate`, which checks an `mcp_oauth` credential stored in a vault. The response is a `vault_credential_validation` object. An excerpt:

```json
{
  "has_refresh_token": false,
  "status": "invalid",
  "mcp_probe": {
    "method": "initialize",
    "http_response": {
      "status_code": 401,
      "content_type": "application/json",
      "body": "{\"error\":\"invalid_token\"}",
      "body_truncated": false
    }
  },
  "refresh": {
    "status": "no_refresh_token",
    "http_response": null
  }
}
```

`mcp_probe` describes the MCP handshake step that failed: its `method`, here `initialize`, and an `http_response` holding `status_code`, `content_type`, `body` and `body_truncated`. `refresh` gives the outcome of the attempted refresh as its own `status` and `http_response`. In this example `has_refresh_token` is `false`, the refresh status reads `no_refresh_token`, and its `http_response` is `null`.